**The `threading.Timer(left, stream.close)` watchdog**

`threading.Timer(left, stream.close)` is the watchdog that the Claude Cookbook's latency optimization notebook attaches to a streamed Claude API request in the Python SDK. `left` is the number of seconds remaining before `deadline`, a `time.perf_counter()` reading. When the timer fires, the connection closes and the event loop stops with an error. A `finally` block cancels the timer, and a check afterward raises `TimeoutError` if the deadline has passed, since the watchdog may have cut the reply short.

```python
left = max(0.0, deadline - time.perf_counter())
watchdog = threading.Timer(left, stream.close)
watchdog.start()
try:
    for event in stream:
        ...
    message = stream.get_final_message()
finally:
    watchdog.cancel()
if time.perf_counter() >= deadline:
    raise TimeoutError
```